# Troubleshooting: a workspace won't come off its EFS customer-owned bucket

These entries cover Enterprise Frontier Safeguards (EFS, in beta) with customer-owned storage, where a workspace's Sealed Safety Data goes to a Google Cloud bucket in your own account.

**The Admin API returns `workspace_policy_violation` on a detach.** Your organization's policy is the thing to check. The error can occur when that policy requires customer-owned storage, or when it requires Anthropic Human Review to be off. Change the policy, then send the detach again.

**The Anthropic managed card can't be selected in the Claude Console.** Change your organization's policy for new workspaces, then return to the workspace's Data retention page. Be aware that the **Anthropic managed** card takes the workspace off EFS, as the **Legacy ZDR** card does, and that it can turn Anthropic Human Review back on.

**Transcripts or Safety Case files still arrive after a detach.** Check whether a second setting still names the bucket. In the Admin API, set both `safeguards_storage` and `transcripts_storage` to type `internal`; a single request can carry the two fields. With both on `internal`, that workspace delivers no more of these files to the bucket. In the Claude Console, look at **Safety Case and Transcript storage** on the Data retention page in addition to **Sealed Safety Data storage**, change it if it shows the bucket, and save.

**You want to switch to a different bucket instead of leaving.** Select the other bucket under **Sealed Safety Data storage**, but speak with your Anthropic account team before you do.